**Status report: what Jamf has built, considered and explored in Claude Cowork**

At the time of his Q&A with Anthropic, Jamf software engineer Nick Benyo described Claude Cowork projects at different stages. A skill is a guided, reusable workflow.

**Built: the self-evaluation skill.** It guides engineers through their performance review. Sessions typically run 60 to 90 minutes with a visible progress checklist, and produce both a file to review and paste back into the original spreadsheet and a summary report with a level assessment and development plan.

**Under consideration: plugins as data guardrails.** Benyo explained that a plugin bundles related skills and configurations and ships as a unit. Jamf was looking at plugins to govern how data gets queried, using the MCPs they include and the logic in their skills. In his example, a plugin might send historical or aggregated requests to the data warehouse first and contact live sources only when real-time data is needed. He said this keeps API load down and responses fast, and the user never has to think about where the data came from.

**Being explored: shared read/write between users.** Benyo called this the most exciting piece, since most work so far had been read-heavy. The skill under exploration offers engineers a guided template to workshop ideas and walk through feasibility, saves the output to a persistence layer, and applies similarity search to link people working on related things.

**Untapped: structured workflows.** Benyo pointed to full React web apps that provision resources and spin up pipelines, usually maintained by an entire team. Because those workflows break when something goes wrong or a step doesn't apply, while Cowork is adaptive by default, he rated them a stronger case than the evaluation skill.